The owner of a small bicycle shop tracks repairs in a niche scheduling tool. She has searched Anthropic's connectors directory, which lists the links that let Claude reach outside tools, and found no entry for it. For now she retypes the day's bookings into Claude each morning.

A custom connector may solve this. When a tool has no entry of its own in the directory, she may be able to add it to Claude as a custom connector, either by finding one that someone else has made or by building one. It isn't guaranteed for every tool. A connector grants Claude access to read, and sometimes modify, data in a service, so the caution that applies to Skills applies here as well: she should only install connectors from trusted sources.